**Why task tracking may be missing on some models**

If an Agent SDK application runs on a model other than Claude Opus 4.7, Claude Sonnet 4.6, Claude Haiku 4.5 or an earlier model, Claude Code leaves out its task-tracking tools until you opt in. An unrecognized model ID is treated the same way. The rule holds from Claude Code v2.1.268 onward, which ships inside the TypeScript Agent SDK starting at v0.3.268. Five tools are affected: the four Task tools (`TaskCreate`, `TaskGet`, `TaskUpdate`, `TaskList`) and `TodoWrite`.